A yoga instructor with her own small studio wants a site where students can see the class schedule. She also wants to keep it running herself afterwards, without hiring a developer for each change. While looking through tools that run on Claude, she finds Lovable in the Claude Marketplace.

Lovable appears there under the category of app building platform and is marked as powered by Claude. Its listing says that it lets anyone build, manage and run apps or websites. All three verbs matter to the instructor, because she needs to make the site and also look after it once it is live. The word "anyone" is the listing's own claim, and it covers someone in her position who does not write code. Claude's stated role in the product is to bring reasoning to Lovable's chat mode, where projects are planned.